`src/lib/internal/toolsets/core.ts` in anthropic-sdk-typescript is the subject of one repository-specific rule in REVIEW.md. Reviewers report as Important two things in that file: a branch on one toolset family, and an option that only one family reads. REVIEW.md says such code belongs in the family's own class or options type.